**Q: New to running agents. My Claude Fable 5.2 bot keeps asking permission for routine chores, its wrap-up notes are what my manager reads, and one call came back with `stop_reason: "refusal"`. What do I look at for each?**

Each one maps to a separate part of Anthropic's prompting guidance for Claude Fable 5.2.

Approval requests that the agent doesn't need, or routine work that it holds, call for keeping caution from piling up. Since your manager reads the final reports or handoffs after long tasks, also work on making those reports easy to follow. The response with `stop_reason: "refusal"` belongs to a different category, safeguard refusals, so look it up under that name.